**Q: I'm new to the Zoom Video SDK on Windows. My audio callback receives an `AudioRawData*`. How do I get the samples and their format out of it?**

Four getter methods cover it, and the Zoom plugin's Raw Audio Capture example (in Anthropic's knowledge-work-plugins repository) calls all of them on each `AudioRawData` object it handles for mixed audio. `GetBuffer()` returns the PCM sample buffer as a `char*`. `GetBufferLen()` returns the buffer's length in bytes. `GetSampleRate()` returns the sample rate, usually 32000. `GetChannelNum()` returns the channel count, 1 for mono and 2 for stereo. The last three return `unsigned int`.

```cpp
char* buffer = data->GetBuffer();
unsigned int length = data->GetBufferLen();
unsigned int sampleRate = data->GetSampleRate();
unsigned int channels = data->GetChannelNum();
```